**Letting a colleague correct Claude mid-task**

Suppose you ask Claude for something and a teammate spots an error in the result. In a direct message (DM), there is no way for that teammate to step in. When the request is made in a public channel with Claude Tag, the teammate can post a correction in the thread and Claude picks it up. Every member can shape Claude this way, through corrections and through the channel's instructions, while Claude works with the team's tools.